**Making fallbacks work through your own relay**

Some apps ship no key and send their Claude requests to a backend relay that attaches the credential, which is `.proxied` authentication in the beta Swift package `ClaudeForFoundationModels` (OS 27 betas). When such an app also wants declined requests retried on other models through the `fallbacks:` parameter of `ClaudeLanguageModel`, the relay takes on one more duty. It must pass along a header that the fallback feature depends on, and that header is `anthropic-beta`.